Someone who built up chats and projects in the Claude for Government web app, and who has since switched to Claude Desktop connected to Claude for Government, doesn't have to start from nothing. Their conversations, projects, and files can be copied across into the desktop app. The tool for this is the import from Claude for Government Web, which runs from inside Claude Desktop.